How many times should a script retry before giving up? A developer at a used-bookstore network is writing the failure branch for a price-tagging plugin. The first check did not finish, she submitted identical files for another try, and the second attempt ended the same way.

Claude Platform's Plugins API sets the stopping point here. If a new content scan of the same files ends `errored` with the same `reason` as before, those files should not be uploaded again, and the next step is to contact support.

Her script can implement this by remembering the `reason` from the first `errored` scan, for example `scan_did_not_finish`. After the new scan ends, it reads `status`, and if that is `errored`, it compares the two reasons. On a match, it halts uploads of those files and alerts a person, who contacts support.